A copy-and-paste slip happened at a car-wash equipment maker. While wiring a private spare-parts server into claude.ai, the developer supplied the address of a different tunnel, and the install kept the mistaken value.

The install belongs to a Claude Enterprise MCP tunnel, which lets an organization's members use a private Model Context Protocol (MCP) server as a custom connector. Every tunnel has its own tunnel domain, such as `abc123.tunnel.anthropic.com`. Route names become its subdomains, so a route named `docs` with the path `/mcp` gives the connector URL `https://docs.abc123.tunnel.anthropic.com/mcp`.

The slip is recoverable. When setup has stored a wrong domain or a wrong ID, that stored value can be corrected, and a dedicated procedure for a wrong domain or ID covers it. To confirm the result afterward, test from Claude, because a browser or `curl` can't send requests to a tunnel domain.